**Q: I'm new to the Zoom API. One of my responses has `"code": 200` in the body along with a message about a rate limit. Since 200 means success, can I ignore the message?**

No. The `code` in the body is Zoom's own error code, which is separate from the HTTP status. The REST API common-errors reference in the partner-built Zoom plugin for Claude shows this body for an HTTP 429 Too Many Requests response:

```json
{
  "code": 200,
  "message": "You have reached the maximum per-second rate limit for this API."
}
```

The call hit Zoom's per-second rate limit. The solution the reference gives is exponential backoff, meaning you retry the request after a wait that grows with each attempt.